A logging tool that shows each Claude API server tool call beside its output has to look across responses. In a turn that combines a server tool (run by the API) with a client tool (run by your code), the `server_tool_use` block comes in one response and its result block in another, where the call is not shown again. Order within `content` therefore cannot connect them. Remember the call's `id` from the earlier response and match it against the field that does the pairing: the result block's `tool_use_id`.